An operations analyst filtering the plant's merged workbook finds a column of small numbers that is blank on many rows, and a second column that is filled on very few. He needs to know whether the blanks are errors.

In the claude-for-manufacturing plugin's consolidated dataset they are expected. `mismatch_class` is an integer from 1 to 8 that classifies a join failure, with the classes defined in `mismatch-classes.md` in the `data-consolidate` skill's reference folder. It is null when the row is matched.

`contradicted_by` is narrower. It is set on a class 6 row only, where it names the source and record showing that the missing activity happened. The contract's example value is:

```
quality_ncrs.csv NCR-2026-0141
```

On any other row `contradicted_by` is null. Both columns appear on every entity tab and are marked "Degrades" rather than required.